"Re-engineering how a global enterprise builds itself" is Anthropic's customer case study about Salesforce, originally published Oct 26 2026. It reported that more than 60% of Salesforce's 83,000 employees used Claude. The study also said that Salesforce was making Claude Code and Claude Enterprise available to all of its developers and knowledge workers as its preferred AI assistant and productivity tools.